**How to pick the right directory control in Claude Code 1.0.x**

Claude Code deals with two kinds of directory: working directories, where the project work happens, and the configuration directory. Releases in June and July 2025 added separate controls for each.

1. **Check the version.** Every control below arrived in a specific release.

   ```
   claude --version
   ```

2. **Add a working directory from the command line.** Use the `--add-dir` CLI argument, which version 1.0.18 (June 9, 2025) added for specifying additional working directories.

3. **Use a home-relative path with the slash command.** The `/add-dir` command gained tilde (`~`) expansion in version 1.0.42 (July 3, 2025). From that release, a path such as this one was supported:

   ```
   /add-dir ~/projects/shared-lib
   ```

4. **Hold bash commands in one place.** Reach for the environment variable `CLAUDE_BASH_MAINTAIN_PROJECT_WORKING_DIR`. Version 1.0.18 introduced it to freeze the working directory for bash commands. It shipped alongside another change to how Claude Code could be run: streaming input was supported without requiring the `-p` (print mode) flag.

5. **Deal with the configuration directory separately.** `CLAUDE_CONFIG_DIR` became respected everywhere in version 1.0.6 (June 2, 2025). Support for `XDG_CONFIG_HOME` in the configuration directory followed in version 1.0.28 (June 24, 2025).

A person who wants steps 2 through 5 all available needs 1.0.42 or later, because tilde expansion was the last of these changes to ship. Without tilde paths, 1.0.28 covered the rest.